A refused credential kind in a Claude Desktop SSH remote session is normally reported as "SSH sessions can't use your model provider settings". The title changes when the host runs Linux or macOS and doesn't name a launcher, which is what starts Claude Code there for an organization, while the `claudeCodeProcessWrapperEnabled` setting is turned on. The user then reads `Your organization's launcher isn't set up on <host>`.